The project-not-found error in the Claude Compliance API, a 404 `not_found_error` such as `No project is found with the provided id.`, is not proof that a project is gone. The Compliance API doesn't return every project in the new projects experience. For that reason, the error can also appear for a project that still exists.